**My manager keeps asking whether our Claude-based ticket router is "ready." How do teams actually decide that?**

Measure it against targets you set beforehand. A Claude ticket routing solution is judged production ready by evaluating its performance against success criteria and thresholds established earlier in the project. To run that evaluation you need test cases, meaning tickets paired with the intent each should receive. Run the classifier on them and compare the results with your thresholds. Example thresholds are 95 percent accuracy out of 100 tests, and a 50 percent average reduction in cost per classification across 100 tests compared with the current routing method. Those numbers are illustrations, so choose values that fit your requirements.